Source files for a drone photography scheduler live on GitHub, yet its maintainer concatenates them into one long message whenever the agent should look at them. Claude Managed Agents can mount the repository in the session instead. The `resources` array of the session-creation request takes an entry with `"type": "github_repository"`. That entry supplies the repo `url`, the `mount_path` where the code appears, an `authorization_token`, and a `checkout` that selects the branch. The agent referenced by the session must already exist. Over cURL:

```bash
curl -X POST https://api.anthropic.com/v1/sessions \
  -H "Content-Type: application/json" \
  -H "x-api-key: $ANTHROPIC_API_KEY" \
  -H "anthropic-version: 2026-10-21" \
  -H "anthropic-beta: managed-agents-2026-04-01" \
  -d '{
    "agent": { "type": "agent", "id": "agent_abc123", "version": 1 },
    "environment_id": "env_abc123",
    "async_tools": { "type": "enabled" },
    "resources": [
      {
        "type": "github_repository",
        "url": "https://github.com/owner/repo",
        "mount_path": "/workspace/repo",
        "authorization_token": "ghp_...",
        "checkout": { "type": "branch", "name": "feature-branch" }
      }
    ]
  }'
```